**Worked example: converting one YUV420 pixel to RGB with ITU-R BT.601**

The Zoom plugin's Linux Video SDK guide calls YUV-to-RGB conversion required for rendering raw video, since most UI frameworks take RGB or RGBA and not YUV. This example applies the guide's ITU-R BT.601 routine to one pixel, with made-up values.

Take a frame 8 pixels wide and the pixel at x = 5, y = 3. In YUV420 (I420), the Y (luminance) plane is full resolution while the U and V (chrominance) planes are each 1/4 resolution, so two indexes are needed:

```cpp
int yIndex = y * width + x;
int uvIndex = (y / 2) * (width / 2) + (x / 2);

int Y = (unsigned char)yBuffer[yIndex];
int U = (unsigned char)uBuffer[uvIndex];
int V = (unsigned char)vBuffer[uvIndex];
```

With integer division, `yIndex` is 29 and `uvIndex` is 1 × 4 + 2 = 6, shared by U and V. The buffers are `char*`, and each value is cast to `unsigned char` as it is read.

Suppose Y = 128, U = 100 and V = 150. The offsets are C = Y − 16 = 112, D = U − 128 = −28 and E = V − 128 = 22.

- R = (298·C + 409·E + 128) >> 8 = 42502 >> 8 = 166
- G = (298·C − 100·D − 208·E + 128) >> 8 = 31728 >> 8 = 123
- B = (298·C + 516·D + 128) >> 8 = 19056 >> 8 = 74

Every result is then clamped to 0–255. These three already fit, but Y = 255 with U = V = 128 would give 278 in each channel, which clamps to 255. The RGB offset is `yIndex * 3`, so the pixel fills positions 87, 88 and 89.